The launch-your-agent skill, which interviews a technical founder about an agent to build on Claude Managed Agents, is designed to open light: a couple of warm sentences, 2–3 archetype examples and an open question. Caveats and guardrails are raised briefly at the moment they matter. After the founder's first answer, the skill lets them explain with one open follow-up before making suggestions. It then takes one cluster of topics at a time, using AskUserQuestion menus for enumerable choices and asking at most one open-ended question per turn.